**How does URL matching work for authorization server entries on self-hosted Claude Managed Agents? Would `https://mcp.example.com/tools` also catch `https://mcp.example.com/toolsets`?**

It wouldn't. In an entry of `agent_identity.wag.authorization_servers`, the list used for workload authorization grants, the `urls` field holds URL prefixes of the MCP servers that the OAuth authorization server protects. Prefixes match whole path segments, so `/tools` covers `/tools/search` but not `/toolsets`. The scheme, host, and port must also be the same. To cover every path on the host, give a prefix without a path, such as `https://mcp.example.com`.

`urls` is one of two required fields. The other is `issuer`, which must be exactly the issuer URL found in the authorization server's metadata.